**`Glob` tool in the TypeScript Agent SDK**

`Glob` does fast file pattern matching, and it works with a codebase of any size. Its input type, `GlobInput`, has two string fields. The `pattern` field is required, and the `path` field is optional, so a call that contains only `pattern` is a valid input.

```typescript
type GlobInput = {
  pattern: string;
  path?: string;
};
```